**Q: If text goes into Claude as token IDs, I figure similar words get similar numbers. So 9906 and 9907 would mean nearly the same thing?**

They wouldn't. A token ID is the number assigned to a chunk of text, and IDs that are numerically close, such as 9906 and 9907, aren't related in meaning. They are just neighbors in a list, the tokenizer's vocabulary. The reverse also holds: "cat" and "kitten" are close in meaning even if their IDs are far apart. Since the ID can't express similarity, a language model needs another mechanism. It assigns each token a multi-dimensional score called an embedding, which makes the token a point in space. Closeness between those points reflects similar meaning, while closeness between IDs does not.